**Q: Checking something before I add it. Edits made through Nutrient PDF Editor go into the file on my own computer, correct?**

Correct, going by the plugin's listing in the Claude marketplace. Nutrient PDF Editor is a plugin for viewing, annotating, filling forms in and redacting PDFs from Claude, and its listing says that "every edit saves straight back to the file on your machine, without leaving the chat." Two points follow from that wording. The destination is the PDF file on your machine, and the claim covers every edit. You also stay in the Claude conversation while the save happens.